**Q: I assumed the transcription callback in the Zoom plugin's Windows captions example also fires for the untranslated text. Correct?**

It doesn't. In the Zoom plugin's Windows Meeting SDK captions example (anthropics/knowledge-work-plugins repository), `onOriginalLanguageMsgReceived` only prints the untranslated text with an `[Original]` prefix and calls no callback at all. The transcription callback, stored in the listener's `m_onTranscription` member, is invoked from the other handler, `onLiveTranscriptionMsgInfoReceived`. For a complete message, that handler prints the text with a `[Transcription]` prefix. If the callback is set, it then passes along the wide string `wstr` and the speaker's ID, `speakerId`.

```cpp
// in onOriginalLanguageMsgReceived
std::cout << "[Original] " << utf8 << std::endl;

// in onLiveTranscriptionMsgInfoReceived
std::cout << "[Transcription] " << utf8 << std::endl;

if (m_onTranscription) {
    m_onTranscription(wstr, speakerId);
}
```